**Testing the header that carries an agent token**

A self-hosted Claude Managed Agents server can deliver its signed agent token to an MCP server in two places. An MCP server entry with an `auth` field sends it as `Authorization: Bearer <token>`, and an entry with `agent_token_header` sends it in `Agent-Identity-Token`. When you test a gateway, pick the header that matches the entry, because each run of `cma-server check-gateway` exercises a single header. With no extra flag, the run tests `Authorization`. To test `Agent-Identity-Token` instead, add `-agent-token-header` to the command.